The Astravue App for Claude connects a conversation to the user's Astravue workspace. According to its Claude marketplace listing, it gives access to that workspace directly from Claude. Three kinds of action are named (search, create, and update), and they apply to three kinds of item: tasks, projects, and spaces.